How was Claude Fable 5 evaluated for safety, and what did Anthropic decide about deploying it? The same pair of questions can be asked about Claude Mythos 5, the model that shares Claude Fable 5's specifications and pricing but is restricted to verified organizations. Anthropic addresses safety evaluations and deployment decisions for the two models in their joint system card, published on anthropic.com under the path `/claude-fable-5-mythos-5-system-card`.